Where does the telemetry go, and which encryption keys are set up? An operations engineer at an internet radio station inherits a Terraform setup for the station's Claude Platform organization and hopes that the state file can answer both questions. She also wants to know whether opening it on a shared screen would expose anything secret.

With the Anthropic Terraform provider, which is in beta, state answers both questions in plain text. For encryption keys, it holds the keys' identifiers. For OpenTelemetry destinations, it holds the endpoint URLs and the header names. State for organization resources such as these contains no secrets.

A shared screen would still show more than she asked about. The same state can list workspaces, service accounts, and federation issuers and rules, so it reveals who and what can act in the organization. Plan output displays the same values.